**Q: Does a picker in a Claude Code mod always show all of its choices? I'm short on space and worried it'll fill my pane.**

It doesn't. A `Select` element has a closed state and an open state. Closed, it shows its label and the current option; in a terminal pane that's one line, such as `Format`, then `Markdown`, then a small down arrow. Open, it lists its options under the label and marks one of them, which the terminal draws in inverse video. After the user picks an option, the list closes again and the picked option shows as the current one. So if the user opens a format picker on Markdown and chooses HTML, the closed line then reads HTML.